A marketing operations lead at a ticketing company is writing an internal guide to the AI tools her team uses for Facebook and Instagram ads. She needs the exact names of the actions that create new things in the ad account, so colleagues can recognize them.

For Lena, the Claude marketplace plugin by Extuitive, the listing names five Meta creation tools:

```
create_meta_campaign
create_meta_adset
create_meta_ads
create_meta_adcreatives
create_meta_custom_audience
```

They line up with the objects that the listing says Lena can create: campaigns, ad sets, ads, ad creatives and custom audiences. A sixth tool, `estimate_meta_reach`, matches the listing's statement that Lena can estimate reach. Her guide can also record the listing's note that every ad lands paused, ready to review.